**Design note: the combined score for our code generation prompt**

**Context.** We evaluate a prompt that asks Claude, through Amazon Bedrock, to produce Python, JSON, or regular expressions. The evaluation harness is written in Python and has two graders. The code grader, `grade_syntax`, parses the output and returns a syntax score. The model grader, `grade_by_model`, covers task following: the response should address the user's task, and the code should be accurate.

**Decision.** Each test case gets one number, the average of both grades, computed inside `run_test_case`:

```python
model_grade = grade_by_model(test_case, output)
model_score = model_grade["score"]
syntax_score = grade_syntax(output, test_case)

score = (model_score + syntax_score) / 2
```

As an illustration, a model score of 8 and a syntax score of 10 combine to 9. The same model score with a syntax score of 0 combines to 4.

**Rationale.** Averaging is simple, and it gives equal weight to content quality (from the model grader) and technical correctness (from the code grader). The even split is not fixed. We can change the weighting if one side turns out to matter more for our use case.

**How we read the result.** The combined figure reflects both the semantic quality and the technical correctness of the generated code, but one score in isolation says little. We treat the first run as a baseline. After each prompt change we rerun the evaluation and compare scores, which shows whether the change actually leads to better, more reliable code generation.